A Claude Enterprise admin who wants to begin group setup has three things to confirm. Is the organization's domain verified, with claiming switched on? Has the provisioning app been set up on the identity provider's side? Is the identity provider connection configured, with single sign-on actually enforced? If any answer is no, group setup cannot proceed. Among the six prerequisites checked before choosing a group structure, these three are the ones that block group setup.